**My Inference hooks parser loops over a user message's content and reads only `text` blocks. A test with a report attached missed the report. What did I skip?**

You skipped the `attachment` block. In the prompt frame that Inference hooks (Claude Enterprise only) send to your AI security server, an attached file is its own content block inside `messages`, and it can sit beside a `text` block in the same user message:

```json
{
  "role": "user",
  "content": [
    {
      "type": "text",
      "text": "Summarize the attached report."
    },
    {
      "type": "attachment",
      "file_name": "q2-report.txt",
      "media_type": "text/plain",
      "size_bytes": null,
      "text": "Q2 revenue grew 14% quarter over quarter..."
    }
  ]
}
```

Add a branch for `"type": "attachment"` and read its `text` field, which holds the file's text content when available. As shown here, `size_bytes` can be null.